**I'm pretty new to iOS, and the media buttons in my Zoom Video SDK app just sit there looking frozen. Where do I even start?**

Start with two checks, both from the iOS troubleshooting guide in the Zoom plugin for Claude, found in Anthropic's knowledge-work-plugins GitHub repository. The first concerns your code: verify the sequencing of the delegate callbacks, meaning the order in which your app's delegate receives calls from the SDK, and verify how the app handles its state transitions. The second concerns the device: confirm that the camera and microphone permission prompts were actually accepted. The guide lists both under the symptom "Media controls appear stuck", so it is worth running through each one.